**Which retention terms cover a returned screenshot**

A screenshot sent back to Claude in a tool result is kept according to the same terms as the rest of the API request. Without a zero data retention (ZDR) arrangement, the standard retention policy applies; with one, the ZDR terms do. Page text and tab state are treated identically. This works because the browser use tool, declared as `browser_toolset_20260801`, is ZDR eligible, subject to restrictions for Covered Models.